"What should we stop resending in full?" asks the lead developer of a fantasy-football advice bot that keeps brushing against its Claude API input limit on game days.

The answer is anything that repeats between requests. Prompt caching suits four kinds of content: system instructions and prompts, large context documents, tool definitions, and conversation history. For this bot, that means its persona instructions, the league rules document, the definitions of its stats-lookup tools, and earlier turns of each chat. Tokens read from the cache are left out of the default input tokens per minute (ITPM) limit, so effective caching can substantially increase throughput without raising rate limits.

To learn whether the changes work, the developer opens the Usage page of the Claude Console (`platform.claude.com/spending/api-usage`), watches the cache hit rate, and tunes the caching strategy from there.